**Identity, workspace, and cost of a customer-billed call**

A call to `/v1/chat/completions` or `/v1/messages` can be paid for by a customer while running under the app's own identity. That happens in the Claude Platform OAuth beta when the app uses the access token from the customer's `billing:attribution` connection. The customer receives the charge, but the caller is the app's operator service account, and the workspace is the app's default one, called `connection_token_workspace_id` in the API. Endpoints outside the token's supported list reject it.